**Q: What do I need to estimate to tell how big a research finding really is?**

A: The `synthesize-research` skill in Anthropic's product-management plugin calls this opportunity sizing, and it estimates four things for each research finding or opportunity area. Addressable users is the number of users who could benefit from addressing it, estimated from product analytics, survey data or market data. Frequency is how often affected users encounter the issue: daily, weekly, monthly or one-time. Severity is how much the issue affects users when it occurs, graded as a blocker, significant friction or a minor annoyance. Willingness to pay asks whether addressing the issue would drive upgrades, retention or new customer acquisition.